**Q: How detailed does the styling get in the Canopy spec from Anthropic's re:Invent demo? Is it just "make it look nice," or are there real numbers?**

There are real numbers. The Canopy build plan is the file `prompts/canopy/BUILD_PLAN.md` in Anthropic's `riv2025-long-horizon-coding-agent-demo` repository, which was built for the AWS re:Invent 2025 demo and is now archived and unmaintained. It describes Canopy, a JIRA-like project management app, and sets component styling to exact values. Text inputs are a good example:

```
- Height: 36px (single line)
- Padding: 8px 12px
- Border: 1px solid #E5E1DB
- Border radius: 6px
- Focus: border #D4A373, ring 2px #D4A373/20
```

A focused input therefore switches to the amber #D4A373 border and gains a 2px ring. Placeholder text is #8896A6, and the background is white.